Kwame's overnight migration script has nobody watching it, so his own code must answer when the agent requests permission to use a tool. He copied a response from another handler that sets `permissionDecision`, which is not a field of this event's output.

In the TypeScript Claude Agent SDK, a `PermissionRequest` hook's `hookSpecificOutput` requires a `decision` object in one of two forms. With `behavior: "allow"`, it can add `updatedInput` (a `Record<string, unknown>`) and `updatedPermissions` (a `PermissionUpdate[]`). With `behavior: "deny"`, it can add a `message` string and an `interrupt` boolean:

```typescript
return {
  hookSpecificOutput: {
    hookEventName: "PermissionRequest",
    decision: {
      behavior: "deny",
      message: "Schema changes wait until morning.",
      interrupt: true,
    },
  },
};
```

To approve, Kwame returns `decision: { behavior: "allow" }`. This nested object differs from the top-level `decision` field, which takes the strings `"approve"` or `"block"`.